A core facility analyst has a finished results folder and three requests: one collaborator wants alignments, another wants something to view in a genome browser, and a third wants the list of open regions. The bio-research plugin's nf-core/atacseq 2.1.2 reference (anthropics/knowledge-work-plugins) names four key outputs and where they sit under `results/`.

The alignments are `*.mLb.mkD.sorted.bam` in `bwa/mergedLibrary/`; they are filtered, deduplicated and analysis-ready. The genome browser files are `*.bigWig` coverage tracks in `bwa/mergedLibrary/bigwig/`. The peak calls from MACS2 are `*.narrowPeak` files in BED format, found in `macs2/narrowPeak/`. The peaks merged across replicates are in `consensus_peaks.bed`, inside `macs2/narrowPeak/consensus/`.

She sends the BAM files to the first collaborator, the BigWig files to the second, and the peak calls with the consensus file to the third.